**Q: Where do MCP prompts usually show up in an app? Is it always slash commands?**

Slash commands are one common pattern, but not the only one. Prompts in the Model Context Protocol (MCP) are server-provided templates that users invoke themselves, and applications typically surface them in one of these ways:

- Slash commands, where typing "/" lists the available prompts, such as `/plan-vacation`
- Command palettes that let the user search for a prompt
- Dedicated buttons for prompts that get used often
- Context menus that suggest prompts relevant to what the user is doing

None of these is mandated. Implementers can choose the pattern that suits their application, and even with a suggesting context menu the user still has to invoke the prompt.